`RevealAccountComplianceReviewNotices` and `RevealAccountComplianceReviewCases` are read permissions for the Safety Cases API, which a team on Claude Platform on AWS uses to review messages that automated safety monitoring flagged. AWS IAM maps them to routes as follows:

```text
RevealAccountComplianceReviewNotices
  GET /v1/compliance/review/notices
RevealAccountComplianceReviewCases
  GET /v1/compliance/review/cases
  GET /v1/compliance/review/cases/{id}
```

Both are account-scoped and take `Resource: "*"`. Neither one authorizes reading the prompts and responses of the flagged messages, which is a separate action.